**`name`, `description`, `input_schema`: anatomy of a Claude tool definition**

These three keys make up a tool definition in the Claude API's `tools` array. `name` identifies the tool, `description` says what it does, and `input_schema` is a JSON Schema object describing the arguments Claude should pass when calling it. The schema uses `"type": "object"`, `properties` and `required`, as in this shortened Python dictionary:

```python
{
    "name": "create_calendar_event",
    "description": "Create a calendar event with attendees and optional recurrence.",
    "input_schema": {
        "type": "object",
        "properties": {
            "title": {"type": "string"},
            "start": {"type": "string", "format": "date-time"},
        },
        "required": ["title", "start"],
    },
}
```